Anyone who obtains a linked customer's access token can run up charges for that customer on Claude Platform for as long as the token remains unexpired. When a token gets out, unlinking the customer comes first and relinking comes second. When a refresh token has simply gone missing, a new link is the remedy. To limit the exposure in Linked billing (beta), put each customer's access token, refresh token and their expiry times in a secret store, readable by the refreshing service alone.